Whether Claude's global hotkey responds on a Linux machine depends on the session type. Under X11 it works. Under native Wayland, it depends on the GlobalShortcuts portal of the desktop in use. That hotkey is called Quick Entry, and it is part of Claude Desktop, whose Linux version is in beta. A separate restriction on the same platform is that computer use is missing from Claude Desktop on Linux at present.